An engineer at a manufacturer on the Enterprise plan opens a design specification in Word and asks Claude to summarize it. Claude will not work with the file, although it handled a meeting agenda minutes earlier. Attaching the specification from another document fails too.

The likely cause is sensitivity label blocking. On Enterprise plans, an organization can block Microsoft Purview sensitivity labels in Claude. With blocking on, Claude for Word does not work with a document that has a blocked label, and it does not upload an attached file that has one. That accounts for both refusals.

One more case produces a refusal for an open document: with blocking on, if Claude cannot read the document's label, it does not work with the document either. The engineer should check the label on the specification and ask the admin which labels are blocked. "Block documents and email by sensitivity label" describes the feature.